# Troubleshooting: Filtered or Grouped Rows Fall Short of the Total

**Applies to:** `GET /v1/organizations/analytics/usage_report`, the legacy Claude Enterprise token usage report.

**Symptom:** A grouped or filtered request shows fewer tokens than a plain request for the same dates.

**Cause 1: the dimension has more than 100 values.** With `group_by[]`, each time bucket lists only its top 100 groups. A group past that cap gets no row in that bucket, and no remainder row collects the difference. To get one total per bucket, send the request without `group_by[]`.

**Cause 2: a Claude Tag category filter is set.** Claude Tag is Claude in Slack. The `claude_tag_categories[]` filter selects Claude Tag usage in the spend categories `dm`, `engaged`, `monitoring`, `proactive` or `scheduled`. Usage without a category never matches, even when all five are listed. If the goal is a value per category, `group_by[]=claude_tag_category` provides that breakdown.

**Cause 3: a Slack user filter is set, or holds the wrong kind of ID.** `claude_tag_user_ids[]` expects Slack user IDs such as `U0123ABCDEF`. It does not work by claude.ai user ID. Two kinds of usage can never match it: usage outside Claude Tag, and Claude Tag usage that is not attributed to a single user. For per-user rows, use `group_by[]=claude_tag_user_id`.

**Cause 4: RBAC group membership differed on the day.** `rbac_group_ids[]` takes tagged group IDs (`rbac_group_...`) or bare group UUIDs. A row matches only if the user belonged to one of the listed groups on the UTC day the usage happened, so usage from a day before someone joined the group is excluded. Usage with no group attribution is always excluded.